Claude suits the job of building a volunteer management system, according to Claude Academy, because it can process complex information and synthesize frameworks. Those two abilities let an organization develop a system with depth and sophistication. The practical gain is time: a complete set of volunteer program materials comes together in hours, where assembling the documents piece by piece would take weeks.